**`fqdnGke` compared with the default egress mode**

`fqdnGke`, an egress mode of the `cma-sandboxes` Helm chart for Claude Managed Agents (beta) on GKE with Dataplane V2, decides by hostname. The default mode blocks private ranges, the cloud metadata server, and the addresses in `egress.clusterCIDRs`. `fqdnGke` has no such list of blocked ranges. Whichever address the name of a listed host resolves to is allowed. For that reason, add a host to `egress.fqdnGke.hosts` only when you trust its DNS.